**If a server is listed in the official MCP Registry, I can assume it's safe, right? It's the official one.**

No. A listing carries no safety guarantee. The official MCP Registry, a central repository of community-developed Model Context Protocol servers, is offered "as is" and without warranties of any kind. Nobody promises the accuracy, completeness, safety, durability or availability of the Registry itself, of the servers it includes, or of Registry Data (the information submitted about servers and their developers).

The Terms of Service also disclaim responsibility for any MCP server or Registry Data. They highly recommend that you evaluate each server yourself, and check whether it suits your intended use case, before deciding to use it.